**What a SPIFFE trust domain controls**

A SPIFFE trust domain, such as `spiffe://prod.example.com`, scopes the `sub` claim of a JWT-SVID, the signed JWT that identifies a workload. It does not tell Anthropic where to find signing keys. When SPIRE federates with the Claude API through Workload Identity Federation in `discovery` mode, Anthropic fetches the keys from the issuer URL, for example `https://oidc-discovery.prod.example.com`. The two values are independent, and nothing requires them to share a hostname.